**How Claude Code decides whether to read AGENTS.md**

`AGENTS.md` is an instruction file that repositories keep for coding agents, and Claude Code v2.1.277 or later can use it as project instructions. By default it acts as a fallback: Claude reads `AGENTS.md` only when the project supplies no `CLAUDE.md`, which is Claude Code's own markdown file for persistent instructions.

Three files decide the check. A `CLAUDE.md`, a `.claude/CLAUDE.md`, or a `CLAUDE.local.md` in the working directory or any directory above it makes Claude read the `CLAUDE.md` files instead of `AGENTS.md`. Other instruction sources play no part in the check. Your personal `~/.claude/CLAUDE.md`, your organization's managed `CLAUDE.md`, and the files in `.claude/rules/` keep loading alongside `AGENTS.md`.

When none of the three deciding files is present, loading happens in two stages. At session start, Claude reads every `AGENTS.md` and `.claude/AGENTS.md` in the working directory and the directories above it. Later, as Claude works deeper in the tree, it picks up a subdirectory's `AGENTS.md` when it opens a file there with the Read tool, provided that subdirectory has none of the three `CLAUDE.md` files of its own.

An `AGENTS.md` loaded this way gets several of the usual instruction-file behaviors. Its `@path` imports are expanded, and patterns in the `claudeMdExcludes` setting, which skips instruction files by path or glob, apply to it. Subagents that start without project instructions also start without these files.

Some similarly named files are never read: `AGENTS.local.md`, `AGENTS.override.md`, and anything under a `.agents/` directory.